**Q: Our monthly reports from Claude come out a little different each time, and it's driving me up the wall. Is there some way to tell it how I like things done so the results match?**

Agent Skills are Anthropic's feature for this. A skill is a folder of instructions and resources that gives Claude details on how you want to create documents, analyze data and automate workflows. For a monthly report, you would write down the way you want the document created and keep it in a skill. Anthropic says that supplying these details gives you consistent outputs every time, and that Claude applies skills automatically. The same approach covers a recurring data analysis or a workflow you want automated.